**I've been prompting Claude with just "translate this." My input is always German and I need Korean out. Should the prompt say more?**

Yes, name both languages. When you want Claude to translate between two specific languages, state the source language and the target language in the instruction:

```
Translate the user's message from German to Korean. Respond with only the translation.
```

The first sentence fixes the direction, and the second asks for the translated text alone. Claude can detect languages automatically, but stating the input and output languages explicitly improves reliability. In a production application, the system prompt is the most reliable home for a language instruction like this one, because it remains stable across every turn. Multilingual support is available on every Claude model.